**Q: I always assumed MCP servers in Claude Code could only respond when Claude calls them. Is there really no way for a server to send something into my session on its own?**

There is a way, as of Claude Code 2.1.80. That version introduced the `--channels` flag, which allows MCP servers to push messages into your Claude Code session. Anthropic released it as a research preview, so treat it with that status in mind. The next release, 2.1.81, extended `--channels` with a permission relay: channel servers that declare the permission capability can forward tool approval prompts to your phone.